Claude Haiku 5.5 subagents under a Claude Opus 5.5 orchestrator landed neither above nor below the lower-effort alternative on Anthropic's internal coding benchmark on Claude Managed Agents. The reference is a straight line, calculated and not run, from sending a share of tasks to Claude Opus 5.5 alone at `low` and the rest to `medium`. At their own cost, subagents passed 0.5 percentage points more than the line with a delegation system prompt (2.3 fewer to 3.2 more) and 1.1 more without it (1.2 fewer to 3.3 more).